A firmware engineer keeps his repository's git data in a folder apart from his working files, on a Mac with an old git install. After an update, Claude Code no longer accepts his project for review.

Two rules that arrived in Claude Code 2.1.285 apply to him. On macOS and Linux, the `/ultrareview` command now requires git 2.31 or newer to upload a local repository. A checkout made with `--separate-git-dir`, the git option that stores the repository data away from the working tree, is now refused as well. Before this release, such checkouts were uploaded with an older method.

Upgrading git to 2.31 or later meets the first rule but not the second. To upload through `/ultrareview`, he also needs a checkout that was made without `--separate-git-dir`.